How long does a Claude account stay logged in on the web app when nobody uses it? The answer is 28 days. If you log in at claude.ai and then do nothing further there, you remain signed in for that period, though activity on the site would extend it. The 28 days are the duration of the session that claude.ai creates at login.